**First time using the Anthropic Admin API: what key, and where does it go?**

*I just want to list our members from a script. What do I authenticate with?*

Most endpoints of the Admin API (the organization-management API under `/v1/organizations/*`) accept either of two API keys. The first is an Admin API key, which starts with `sk-ant-admin` and is created in the Claude Console by organization admins. The second is an organization-scoped API key linked to a user or a service account.

Put the key in `ANTHROPIC_API_KEY`. The default Anthropic SDK client and the `ant` CLI both read it automatically:

```bash
export ANTHROPIC_API_KEY=sk-ant-admin...
```

A few endpoints, namely service accounts, federation issuers and federation rules, reject API keys and need an `org:admin` OAuth token.